# Decision guide: who should create the worktree for a Claude Code session?

A worktree is a separate working directory that keeps one Claude Code session's edits apart from another's. Three routes produce one, and the repository decides which fits.

**The project uses git with nothing unusual.** Run `claude --worktree <name>`. Git is the default mechanism for worktree isolation, and a `.worktreeinclude` file can carry gitignored files such as `.env` into every new worktree.

**The project uses Mercurial, Perforce, SVN or another system.** Configure a `WorktreeCreate` hook for creation and a `WorktreeRemove` hook for cleanup when the session ends. Plan for one consequence: the creation hook takes the place of the default git behavior, so Claude Code doesn't process `.worktreeinclude` when you pass `--worktree`. The hook script itself has to copy any local configuration files.

**The project uses `git replace`, and you need the replaced content.** Create the worktree yourself. `git replace` records substitute objects under `refs/replace/`, but a worktree made by Claude Code contains the original objects' content. Claude Code runs its checkout commands with `GIT_NO_REPLACE_OBJECTS=1`, and exporting a different value for that variable changes nothing because Claude Code ignores it. Use git directly and start Claude Code in the new directory:

```bash
git worktree add ../project-feature-a -b feature-a
cd ../project-feature-a
claude
```